**Q: Installed Claude Code, typed `claude`, got `command not found`. Now what?**

Verify your PATH, the list of directories that your shell searches for commands. That is the fix when the shell reports `command not found` for `claude` after you install Claude Code, and it is also the fix when the message says `claude` is `not recognized`.

After a native install, the check belongs in a new terminal window opened once the installer has finished, so make sure that you tested there. When the PATH is sorted out, confirm the result with:

```bash
claude --version
```

If the installation works, the output is a version number followed by `(Claude Code)`.